A company that Tomás follows reported after the market closed, and the stock jumped. His habit is to hunt down the press release and the call transcript, download both, and copy passages into a chat window one at a time.

Claude Cowork can do that retrieval for him. With the S&P Global connector enabled, Claude pulls a company's earnings release and its earnings call transcript directly. The connector is required context for the post-earnings model update, so Tomás has to enable it before he starts. He then includes the step in his Cowork prompt:

```
Pull the earnings release and call transcript from S&P
```

The connector supplies the earnings data only. His own financial model comes from a folder that he attaches in Cowork, and Claude checks it against the release and transcript it pulled.